Edits made to a design or slide deck on an old device don't reach a new device that already has that item, because an import in Claude Desktop on third-party (3P) leaves existing ones untouched. Replacing one takes a deletion under **Artifacts** on the new device followed by another import of the same zip file, at the cost of its comments and of any work done on it there. The affected items appear on the import's final screen under **Artifacts already on this computer**.